Either switching on access or reporting to Anthropic may still be ahead of you after a cloud account link is verified in Anthropic's Verification Portal. Telling your account team which accounts or projects are now linked is the step for those who linked in order to send user profile IDs. Turning on program access for the linked account is the step on an AWS account or a Google Cloud project linked for the Cyber Verification Program.